**Runbook: a session with `/claude-api preserved-thinking-migration`**

*Use when:* an existing harness calls a Claude model with preserved thinking, such as Claude Fable 5.2 or Claude Haiku 5.5, and may be rewriting earlier turns. Preserved thinking is the Claude API check that accepts a replayed `thinking` block only if the conversation before it matches the block's `signature`.

**Before you start**

- If the check is unfamiliar, read Breaking change 3 in the guide to migrating to Claude Fable 5.1 from Claude Fable 5. That is the published explanation, covering the three-step check and the append-only form of each edit.
- You do not have to run the `cost-optimize` subcommand first. The two workflows are siblings, and neither depends on the other.

**During the session**

1. The workflow opens by fixing the scope, the quality bar and a baseline.
2. It looks for the edits that your particular harness makes. A suspicion becomes a finding when the Claude API's own response proves the break.
3. Edits are repaired one at a time.
4. Each repair is confirmed the way the break was: by what the API returns.

Along the way it presents a break profile, the causes in ranked order, and the measured result of every fix.

**At the end**

You receive two deliverables, the break profile and the changes.

**Afterwards**

Look at your cache-hit numbers. Most edits that invalidate thinking also restart the prompt cache, so a fix usually shows up there as well. If an earlier `cost-optimize` run flagged a mid-task cache-breaker, expect it to reappear here as a thinking break, because it is the same finding.